**In the scientific-problem-selection skill of Anthropic's bio-research plugin, I assume you finish all eight skills and only then show the plan to your mentor. Is that right?**

No. The first-month plan in the Skill 9 Meta-Framework, which coordinates Skills 1-8, places the mentor check in the middle. You work through Skills 1-4 first, which the framework calls the foundation: ideation, risk assessment, impact assessment and parameter strategy. You then share the result with a mentor for an alignment check and iterate if major changes are needed. After that you complete Skills 5-8, labeled execution planning, which produce the decision tree map, the adversity playbook, a problem inversion analysis if one is needed, and the integrated project plan with communication materials.